Allowing or blocking workflow runs for a Claude Managed Agents agent is expressed in Anthropic's Terraform provider with a pair of optional nested attributes. Blocking uses `disabled`, which carries no fields at all. Allowing uses `enabled`, inside which a configuration may add `inline_agents` and `predefined_agents` to shape what a run's plan can define and use. The pair lives in `multiagent.multiagent_20261001.workflows` on the `anthropic_beta_agent` resource.

```terraform
multiagent = { multiagent_20261001 = { workflows = { disabled = {} } } }
```